**Worked example: pricing a workload on Claude Mythos 5.1**

A verified organization plans a job on Claude Mythos 5.1 that consumes 4 million input tokens and produces 1 million output tokens.

*Base rates.* Input costs $10 per million tokens and output costs $50 per million tokens. The job costs 4 × $10 + 1 × $50 = $90.

*Batch API.* Batch requests are discounted 50% on input and on output alike, so the same job costs $20 + $25 = $45.

*Prompt caching.* Caching charges one rate for writing prompt content to the cache and another for reading it back. On Claude Mythos 5.1, a 5-minute cache write is $12.50 per million tokens, a 1-hour cache write is $20, and a cache read is $0.25. Suppose a separate job writes a 200,000-token prompt to the cache once and reads it ten times, for 2 million tokens read. The write costs $2.50 at the 5-minute rate or $4.00 at the 1-hour rate. The reads add $0.50.

The $0.25 figure is 2.5% of the $10 base input price. That percentage covers Claude Fable 5.2, Claude Mythos 5.2, Claude Fable 5.1 and Claude Mythos 5.1. Claude Opus 5.6, Opus 5.5, Sonnet 5.6 and Sonnet 5.5 charge 5% for cache reads, and other models charge 10%.

*Comparison.* Claude Fable 5.2 lists at $8 input and $40 output, so the first job would cost $32 + $40 = $72 at base rates. It matches Claude Mythos 5.1 on 1M context, 128K max output, always-on adaptive thinking, `high` default effort and a June 2026 knowledge cutoff.